`Operation not permitted` from a `git clone` that Claude Code runs in its sandbox on macOS, aimed at a new folder in the working directory, can come from the default value `false` of `sandbox.allowNewRepositories`. On Claude Code v2.1.346 or later, user or managed settings can lift the block:

```json
{"sandbox": {"enabled": true, "allowNewRepositories": true}}
```

Doing so makes the sandbox weaker. The target folder must also be no more than two levels inside the working directory, and a dot-prefixed path such as `.build/lib` remains off limits.